The self-hosted Agent Proxy (public beta) handles a Claude Code session's request in four steps:

1. It decrypts the request with its interception certificate authority (CA), which your sessions trust.
2. A request hook, if you installed one, can block or answer the request first.
3. It sends Anthropic a check describing the request, and Anthropic answers what to do.
4. For an allowed request, it adds the host's credential, if one is set up, and forwards the request from your network.

Connections to the Anthropic API, and GitHub traffic with Anthropic-managed git, skip some of these steps.